A backend engineer on a language-tutoring platform is asked to estimate the work of letting schools pay for the platform's Claude usage through their own Claude organizations. She has integrated several third-party logins and wants to know whether this handshake is a familiar pattern or something custom.

It is a familiar one. Linked billing, part of the beta Claude Platform OAuth service, links a customer through the OAuth authorization code flow with PKCE. Her back end redirects the browser to the approval page on `auth.claude.com`. A school user with the Admin or Billing role approves the app, and the browser returns with a one-time code. The back end exchanges that code for OAuth tokens and the ID of the connection, the link between the school's organization and her app.